**Standard results versus full records in OpenAlex**

Funding, topics, citations by year and a complete author list with affiliations and ORCID researcher identifiers belong to a full record. Any result, by comparison, arrives with its title, authors, venue and year, plus a citation count, field-weighted citation impact, an open-access link and the abstract. These two levels of detail are what the Claude marketplace listing promises for the OpenAlex connector, which searches OpenAlex's index of scholarly works.